Site foremen dictate daily logs into a construction app that calls Claude. A new engineer tries three ideas: pasting Claude's earlier reasoning into the foreman's next message, marking that reasoning for caching, and resending a reply that stopped mid-thought as the final item so that it continues. All three fail.

The reasoning lives in thinking blocks, and the Claude API returns a 400 error in each of these cases:

- A thinking block appears in a `user` message.
- A thinking block carries `cache_control`.
- The request ends with a thinking block.

The blocks belong in the assistant message that they came in, unchanged. The interrupted reply is still usable: a thinking block that `max_tokens` cut off is accepted when a `user` message comes after it. The engineer keeps the truncated assistant message and appends a user message asking for the rest of the log.